Wen plans purchasing for a tea importer. He needs to know what stock information Claude could look up in the company's ShipBob account, both broadly and for one particular item.

The ShipBob connector for Claude, which gives Claude live access to a merchant's ShipBob data, has eight inventory tools. There are four base tools, covering inventory, inventory level, locations and lots, and each one has a variant whose name ends in `-by-inventoryid`:

```
inventory-get-inventory
inventory-get-inventory-by-inventoryid
inventory-get-inventory-level
inventory-get-inventory-level-by-inventoryid
inventory-get-locations
inventory-get-locations-by-inventoryid
inventory-get-lots
inventory-get-lots-by-inventoryid
```

The pairing lines up with Wen's two kinds of question. For lots, as an example, the base tool is `inventory-get-lots`, and the variant named for an inventory ID is `inventory-get-lots-by-inventoryid`. The same pattern holds for the other three. ShipBob's listing in the Claude marketplace gives spotting items about to stock out as one use of the connector.